**How does the hillclimb loop know which round is "best"?**

*Our report shows several numbers for our Claude app. Does the loop just crown whichever round tops the headline metric? We care about what happens to cost too.*

`best` is picked against the `goal` field in `_state.json`, the state file of the `/claude-api hillclimb` loop, so the headline metric is not followed blindly. The goal records three things: the metric or perf field being optimized, its direction, and the metrics that must hold.

```json
{ "goal": {"target": "pass", "direction": "higher", "hold": ["cost_usd"]} }
```

This example pushes `pass` higher while `cost_usd` holds. The target may also be a perf field, meaning a measure such as cost or latency.